# Retrospective: Two Sprints of Prompt Edits on a Claude Recipe Assistant

**What happened.** A team building a recipe assistant on the Claude API heard two complaints: answers felt "off", and each request cost too much. The team rewrote the prompt repeatedly for two sprints and could not say afterward whether the assistant had improved.

**Finding 1: nobody had defined "better".** Anthropic's prompt engineering guide assumes three things are in place before a prompt is improved: clearly defined success criteria for the use case, some ways to test empirically against those criteria, and a first draft prompt. The team had only the draft. When any of the three is missing, the time should go into establishing it first.

**Finding 2: the cost complaint was handled only as a wording problem.** The guide concentrates on success criteria that prompt engineering can control. Some criteria, and some failing evals (empirical tests of output against the criteria), are best solved another way. Latency and cost are an example, since choosing a different model sometimes improves them more easily than prompt engineering does. The team never tried this.

**Actions.**

1. Pause prompt edits until the success criteria are written down.
2. Build tests against those criteria, using Anthropic's page "Define success criteria and build evaluations" for tips and guidance.
3. For each failing eval, ask whether prompt engineering is the best remedy before assigning prompt work.
4. Evaluate a different model as a candidate fix for the cost complaint.
5. Resume prompt revisions for the criteria that a prompt can control.